Two developers at a bicycle-rental company test a customer-support agent on a Docker Compose install of self-hosted Claude Managed Agents. Their shared relay accepts Claude API requests and one long-lived credential, and they want the server to call it with as little configuration as possible.

They keep the default `anthropic` provider. `ANTHROPIC_BASE_URL` gets the relay's address, and either `ANTHROPIC_API_KEY` or `ANTHROPIC_AUTH_TOKEN` gets the credential that the relay expects. With the token, `ANTHROPIC_API_KEY` has to be removed in the same change.

On Docker Compose, the variables go in `.env`, not in the shell. Values exported in a shell take priority over `.env`, so every `docker compose` command starts by unsetting all three:

```bash
env -u ANTHROPIC_BASE_URL -u ANTHROPIC_API_KEY -u ANTHROPIC_AUTH_TOKEN docker compose up -d
```

The command is `up -d` because a restart doesn't reread `.env`.